A schema-bound request can succeed routinely and reveal a problem only on the day it is refused. Suppose the schema contains a keyword outside JSON Schema, or exceeds the backup model's limits (Claude 5.5 and earlier models have stricter ones). The Claude API lets the request through because the requested model accepts it. If the requested model or a fallback model is later than Claude 5.5, the refusal can come back with no retry, in streaming and non-streaming mode. Under the server-side fallback beta, the cause is a schema the API can't enforce on the fallback model.